A chief executive bought coding agents for the engineers and expected faster launches to follow. Code now arrives quickly, but the product and design leaders run their approvals exactly as before, and he wonders whose job it is to fix that.

DoorDash co-founder Andy Fang argued that the job belongs to everyone. Speaking in an "Office Hours with Boris Cherny" conversation, he said that really taking advantage of AI velocity is "not just an engineering problem, it's a whole company problem."

In Fang's view, cross-functional leaders need to be brought in and must change the way they work in order to unlock that velocity. He used product review as his example. Leaders need to be okay with it not necessarily working the same way, and he also raised the question of whether DoorDash needs product review at all.